Request logs can capture whatever sits in a URL, including the key and value of a project tag filter such as `tags[claude_project][cost_code][]=CC-4410`. In Claude Platform's Usage and Cost Analytics API (beta header `analytics-usage-cost-2026-08-24`), grouping reaches the same rows without sending the value:

```
group_by[]=tags.claude_project[cost_code]
```

The caller then picks out the rows for `CC-4410`. Two conditions apply: the request must stay within the limits on grouping by project tag, and the key `cost_code` still appears in the URL.